**"Run it" in the claude-code-playground entry template**

"Run it" is a section of `_template/README.md`, the entry template in the Anthropic DevRel team's anthropics/claude-code-playground repository. It has two parts. **Requirements** comes first and lists accounts, environment variables (with a `.env.example` if there are any), and anything else needed that is not in the README's Dependencies table, which covers runtime and build dependencies. **Steps** follows as a numbered list.